# How to sequence new settings when rolling out Claude Desktop v20.24353.0

Several settings that Claude Desktop v20.24353.0 (2027-01-05) added for third-party (3P) deployments cause trouble if they reach devices too early. This order respects the conditions that came with them.

1. **Update Linux devices first.** The release required this before any new setting was deployed.

2. **Add the monthly token window.** Set `inferenceTokenWindowPeriod` to `monthly` so that every user's token count restarts on the first of each calendar month, UTC. Set `inferenceMaxTokensPerWindow` and `inferenceTokenWindowHours` alongside it, with 720 hours for older versions. At release, this setting had to stay out of a Claude apps gateway's configuration, since the gateway would not start with it.

3. **Switch web search device by device.** On a `managedMcpServers` entry, `replacesBuiltinTools.WebSearch` sends web search through a tool of that server that you name, and the tool must take the text as `query`. If `disabledBuiltinTools` contains `WebSearch`, remove it only for devices on this version. Older ones would search at your provider.

4. **Finish updating all devices.** The last two steps depend on it.

5. **Put `defaultModel` in the device profile.** It sets the model that new chats, tasks and Code sessions start on when `inferenceModels` is not set. It can replace users' own picks once.

6. **Raise the pricing multiplier or the tag count.** The release allowed `inferenceModelPricingMultiplier` up to 10 and `usageTags` (beta) up to 64 tags, and it gave `inferenceModelPricing` rates for 1-hour cache writes and long prompts. A multiplier above 1, or more than 16 tags, can make older versions block WSL sessions, so those values wait for a fully updated fleet.